Creating a new monitoring group in Zoom Phone means sending POST to `/phone/monitoring_groups`; the Zoom Phone API identifies this operation as `createMonitoringGroup`. Seeing which monitoring groups an account already has uses the same path with GET instead, and that operation is `listMonitoringGroup`. Neither request places a group ID in the path. With the base URL included, the listing call looks like this:

```
GET https://api.zoom.us/v2/phone/monitoring_groups
```